Three to six sentences is the target length for a TRES Finance report recommendation in Claude Code. Within that space Claude is told to name a single primary report, the Excel tabs and columns worth looking at, relevant filters or date parameters, and the API type so that a user or an automation can generate the report programmatically. Other reports are mentioned only when they help, and the goal is usually inferred from context, with one clarifying question reserved for genuine ambiguity. These instructions come from the TRES Finance plugin's tres-report-advisor skill, whose full 18-report catalog is in `references/report-catalog.md`.